**Worked example: one revenue line through the financial-statements skill**

The financial-statements skill in Anthropic's finance plugin (repository anthropics/knowledge-work-plugins) tells Claude how to measure a variance, meaning the gap between a line item and its comparison figure. The amounts below are invented for illustration.

Suppose service revenue was $2,000K in the prior period (1,000 units at $2,000) and $2,310K in the current period (1,100 units at $2,100), against a budget of $2,250K.

**Measuring the change.** The dollar variance is current period minus prior period, or $310K. It can also be taken as current period minus budget, which gives $60K. The percentage variance is (Current - Prior) / |Prior| x 100, here 15.5%. The denominator is an absolute value, so an operating loss that narrows from $400K to $300K shows as +25%. Changes in margins and ratios are stated in basis points, where 1 bp = 0.01%: a gross margin that slips from 62.00% to 61.25% has fallen 75 bp.

**Testing materiality.** The skill's example thresholds scale with the size of the line and are meant to be adjusted for each organization. Lines over $10M use $500K and 5%, lines of $1M to $10M use $100K and 10%, and lines under $1M use $50K and 15%. This line belongs to the middle band, and its change from the prior period exceeds both limits.

**Splitting out the drivers.** The volume effect is the change in volume at prior period rates: 100 x $2,000 = $200K. The rate/price effect is the change in price at current period volume: $100 x 1,100 = $110K. Together they explain the full $310K. A mix effect would arise if composition shifted between items with different rates or margins. A timing effect would arise if items moved between periods, which is not a true change in run rate.

The skill does not provide financial advice, and qualified financial professionals should review statements before reporting or filing.